**Worked example: two join failures in a React Native meeting app**

Suppose a developer is embedding Zoom meetings in a React Native app and the first join attempt fails. Before deep debugging, she opens the Meeting SDK React Native 5-Minute Preflight Runbook, the `RUNBOOK.md` in `partner-built/zoom-plugin/skills/meeting-sdk/react-native/` of the anthropics/knowledge-work-plugins repository, which is part of the partner-built Zoom plugin for Claude.

She had already begun a custom interface. The runbook recommends choosing the default/full UI first and moving to a custom UI after join/start is stable, so she returns to the default.

**Failure one: a 401.** The runbook's decision tree links 401 and signature errors to backend signature claims, time skew, or an app credentials mismatch. She reviews the first two items on its credential list, which are the Meeting SDK app's Client ID and Secret and the Meeting SDK signature/JWT that her backend generates. In this example the credentials on the backend do not match the app, and correcting them clears the error.

**Failure two: the UI loads, but she cannot get in.** For this symptom the tree names a wrong role, ZAK or password field, or invalid meeting data. That sends her to the remaining credentials: the `meetingNumber`, the password and the ZAK, which host start flows use when needed. She is trying to start the meeting as host and has supplied no ZAK. After she adds it, the start flow completes, and she can resume work on the custom UI once it proves stable.